**Q: Short version, please. What did Anthropic find about how people check Claude's output?**

Anthropic's Education Report "How people check Claude's work" interviewed 129 Claude Academy participants about discernment, meaning how they judge the accuracy and relevance of Claude's output. Three patterns stood out:

1. Checking Claude's outputs usually means validating them against external sources, such as documents, tests, other people, or another AI.
2. The biggest barrier to discernment is a lack of domain expertise, ahead of time pressure.
3. Errors that are caught too late can spur people to adopt creative new discernment habits.

Most respondents were daily Claude users of six months or longer, so these patterns describe that experienced group, and the report makes no prevalence claims beyond it.